**Q: Before I install the Commercial Counsel plugin from anthropics/claude-for-legal, I need our contract system, DocuSign and Slack all hooked up, right?**

No, none of them is required. The cold-start-interview skill, which runs setup for the plugin (`commercial-legal` in Anthropic's GitHub repository anthropics/claude-for-legal), says the plugin can work with four kinds of integrations: CLM (contract lifecycle management) systems such as Ironclad or Agiloft, e-signature such as DocuSign, document storage (Google Drive, SharePoint, Box), and Slack. It tells users: "You don't need all of these. Core features work with file access alone." When a feature needs a connector that is missing, the skill says the feature falls back to a manual alternative instead of failing silently.